**Q: Inside my Claude Code `ConfigChange` hook script, how can I tell what was edited?**

Read two fields from the JSON input, which come on top of the common input fields that hooks receive. `source` says which type of configuration changed, and `file_path` gives the path of the modified file. Here is the input after an edit to project settings:

```json
{
  "session_id": "abc123",
  "transcript_path": "/Users/.../.claude/projects/.../00893aaf-19fa-41d2-8238-13269b9b3ca0.jsonl",
  "cwd": "/Users/...",
  "hook_event_name": "ConfigChange",
  "source": "project_settings",
  "file_path": "/Users/.../my-project/.claude/settings.json"
}
```

`file_path` is optional, so the script should cope with input that lacks it. For command hooks this JSON arrives on stdin, and for HTTP hooks it arrives as the POST request body.